**Which tool reads a claude.ai artifact link**

Handing Claude Code a link to a claude.ai artifact led to a different tool choice after September 18, 2026. With version 2.1.277, WebFetch was passed over for such links whenever the preferred tool was available to Claude. The tool that Claude picked for reading them was the Artifact tool.